**Shared identity providers and self-hosted Claude Managed Agents**

A shared identity provider, such as Google or GitHub Actions, signs tokens for all its customers under one issuer URL. For a self-hosted Claude Managed Agents server using single sign-on, this means outsiders can obtain a token for your server's audience. Only the `roles` entries of the issuer configuration, which map groups to roles, keep those outsiders out.